**`export ANTHROPIC_API_KEY="sk-ant-..."`**

This shell command stores a Claude API key in the `ANTHROPIC_API_KEY` environment variable, with `sk-ant-...` standing in for your real key.

```bash
export ANTHROPIC_API_KEY="sk-ant-..."
```

Its effect is limited to the current shell session. While that session lasts, the Claude SDK and the `ant` CLI, Anthropic's command-line tool, read the variable automatically. Making the key available in every new shell, or setting it on Windows, is a different setup from this one command.